A podcast company turns transcripts into show notes with ordinary, non-streamed calls. Its developer plans a cleanup step that strips half-finished text whenever the first model quits mid-draft and a backup finishes the job.

That step has nothing to remove. Under server-side fallback on the Claude API (beta, header `server-side-fallback-2026-07-01`), a non-streaming response puts the `fallback` blocks, which mark each handover, at the front of `content`, with the fallback model's content after them. If the first model refused partway through, its output is left out of the response, and the fallback model begins without it.

The budget is another matter. The omitted output still shows in `usage.iterations` and is billed, so cost tracking should read those entries.

One exception applies: when the request enables Resumable Messages, different rules decide which blocks stay in `content`.